**Catching git and rm inside longer command lines**

Luis, a site reliability engineer, wants a script to see every git command that Claude Code runs. He worries that chained commands will hide them and has started writing his own parser.

A hook's `if` field, a permission rule that filters when the handler runs, already looks inside Bash input. Claude Code strips leading `VAR=value` assignments, checks each subcommand, and checks commands inside `$()` and backticks.

| `if` pattern | Bash command | Hook runs? |
| :- | :- | :- |
| `Bash(git *)` | `FOO=bar git push` | yes |
| `Bash(git *)` | `npm test && git push` | yes |
| `Bash(rm *)` | `echo $(rm -rf /)` | yes |
| `Bash(rm *)` | `echo $(date)` | no |

In the last row no subcommand matches `rm *`. Luis can set `"if": "Bash(git *)"` on a `PreToolUse` handler. The filter is best-effort, so enforcing an allow or deny belongs to the permission system.